**Questions and answers on `/ip-legal:customize`**

*What is the command for?*
It runs the `customize` skill of ip-legal, the IP Counsel plugin in Anthropic's claude-for-legal repository. A user can alter a single item in the IP practice profile with no hand-edited YAML and no repeat of the cold-start interview, the setup step that writes the profile.

*How does a user ask?*
The command accepts a section name or a description of the change. Phrases such as "update my profile", "edit my config", "change my [thing]" and "customize" are the requests it is meant for.

*Where are matter and connector settings?*
Workflow holds matter workspaces (matter IDs, family IDs), the docket feed and the invention intake form. Integrations holds status and fallbacks for the patent docket system, trademark office connectors, Slack and document storage.

*Will the user learn what a change does?*
The skill has Claude explain downstream effects and gives three examples. A new ship-blocker open source license makes `/oss-review` fail reviews that include it rather than warn. A new trademark watch class appears in `/portfolio` watch reports, and `/infringement-triage` routes its findings accordingly. Shifting enforcement posture from aggressive to middle makes `/cease-desist` offer cure-letter drafts first for ambiguous cases instead of going straight to a cease-and-desist letter.

*Can an edit reach beyond ip-legal?*
Yes. Claude is told to write changes to company name, industry, jurisdictions, practice setting or stage to `~/.claude/plugins/config/claude-for-legal/company-profile.md` and to note that all 12 plugins are affected.

*Can review tags be switched off?*
The skill says not to remove the `[review]` flag, source attribution tags or `[verify]` tags on cited authorities, and not to suppress clearance confidence on `/clearance` output. It calls these load-bearing and tells Claude to flag guardrail degradation.